A level under 2, on a 0-5 scale that tops out at 5 for the best quality, is what the Zoom plugin's sample code treats as a poor network in the Zoom Video SDK for Web. Each reading names its direction in `payload.type`, which is 'uplink' or 'downlink', and gives the number in `payload.level`. An app receives these real-time readings by listening for `network-quality-change` on the client.

```javascript
client.on('network-quality-change', (payload) => {
  if (payload.level < 2) {
    console.warn(`Poor ${payload.type} network quality: ${payload.level}`);
  }
});
```